**`satisfied` arrived with `iteration: 1`. So it passed on the first try?** I'm reporting first-pass rates for Claude Managed Agents outcomes.

No, it passed on the second evaluation. For an outcome in Managed Agents (beta), a grader checks the agent's work against your rubric, and `iteration` is a revision counter that starts at zero. The first evaluation is `0`, the re-evaluation following the first revision is `1`, and the count continues from there. A first-pass success is therefore a `satisfied` result with `iteration` `0`.

The field appears on all three grading events: `span.outcome_evaluation_start`, `span.outcome_evaluation_ongoing` and `span.outcome_evaluation_end`. Add one to it when you want a human-friendly evaluation number.